The siege skill of the math-proof plugin for Claude Code gives its judge, the sub-agent that plans each round, a two-way choice once the claims ledger qualifies for an early conclusion before round MIN_ROUNDS. In that same step the judge either concludes, or raises the goal to a more significant statement and composes a wave of queries for it. The skill's instruction is explicit: "Do not run further waves merely to reach round {MIN_ROUNDS} or to polish — the proof-writing steps that follow do the polishing."